**Q: Exponential backoff on a 503 is always harmless, right? My HTTP wrapper does it for the user profile unlink call too.**

Not for this call. After a `503` from the Claude API's `POST /v1/user_profiles/{id}/unlink`, repeating with backoff has two limits. It works only within a day of the first request. It also ends every connection that your app has on the profile, so if the Linked billing customer approved your app again in the meantime, the retry ends that new connection too.

The alternative avoids both limits: send a revocation request to `auth.claude.com` for each `connection_id` that you had stored before the failure. That works at any time and leaves a newer connection alone. Claude Platform OAuth, which includes Linked billing, is a Beta Service whose behavior can change, and it might not be suitable for production use.